A restaurant group develops menus with a head agent that assigns costing and allergen research to helper agents. The chef wants an inbox showing only what the helpers send back up, without the assignments going out.

In a multiagent session of Claude Managed Agents (beta), two events cover messages between threads. Their direction is relative to the thread whose stream carries the event: `agent.thread_message_sent` means this thread sent a message to another, and `agent.thread_message_received` means a message from another thread arrived here.

On the primary thread, received messages are reports or questions that an agent sent to the agent the session runs. Sent messages are that agent's tasks or follow-ups. The inbox therefore lists `agent.thread_message_received` from the primary thread's stream. On a helper's own stream, the same event name means a message arriving for the helper.